To keep things current, a ski resort's concierge bot rebuilds its tool descriptions on every turn, splicing in the names of lifts that are open. It runs on Claude Sonnet 5.6 through the Claude API. Long chats stop hitting the prompt cache, and follow-up requests come back with a 400.

Both symptoms trace to editing an entry in `tools[]` during a conversation. First, tools sit at the very front of the prompt prefix, so the cache restarts. Second, the thinking blocks from earlier turns become invalid, and sending them back returns a 400 on every account on Claude Sonnet 5.6.

The fix is to leave `tools[]` as first sent. With beta `inline-tools-2026-09-15`, the bot can append a `system` message with a `tool_addition` whose `tool` is `{"type": "tool_definition", "definition": {...}}`. Without that beta, it keeps the text frozen and introduces new text in a new conversation.